Keys that end along with their owner are the recommended choice for new Claude API integrations: a personal key doesn't outlast the person, and a service account key doesn't outlast the service account. An older Developer API key type lacks that link. It represents nobody, it works in the workspace that it was created in, and archiving that workspace makes it stop working. This legacy type is the workspace key, produced by choosing **Not linked** at creation in the Claude Console.